Claude-powered artifacts, the AI-powered apps built and hosted in the Claude app, are distributed by link. Anthropic's July 25, 2025 article states that once an app is ready, its creator can share it instantly this way. No deployment process is needed between finishing the artifact, which interacts with Claude through an API, and handing it to other people.